Two worries keep a family law clinic supervisor busy over the break: some cases still have no student lined up, and some filings will come due almost as soon as classes resume. The cohort summary written by `/semester-handoff`, a skill in the legal-clinic plugin of Anthropic's claude-for-legal repository, has a section for each worry. The Unassigned section lists every case whose incoming student is marked "TBD"; the professor assigns those cases before the next semester begins. A second section, titled "Deadlines within 30 days of semester start", is pulled from the clinic's `deadlines.yaml` file, and it names the cases that the new cohort hits running. By reading both sections together, the supervisor can see whether an orphaned case also carries an early deadline and give it an owner first.